Thirty cases felt right to the developer of a Claude-powered heating-repair quote tool, because the shop manager can read thirty over lunch. The plan is to tune the prompt repeatedly and ship any version that gains ten points of pass rate.

Reviewability alone does not settle the size when hill-climbing, meaning repeated rounds of change measured against the score, is planned. The Claude API skill's build-eval workflow (`/claude-api build-eval`) puts two numbers side by side: the improvement worth acting on and the noise floor, roughly `1/sqrt(n·reps)` for a pass rate, with `n` cases and `reps` repetitions each.

Thirty cases run once give about ±18 points, so a ten-point gain would be indistinguishable from chance. Five reps per case bring the figure to about ±8. The developer shows the manager that comparison and sets cases and reps before the first paid round.